**Claude apps gateway sign-in**

The Claude apps gateway is Anthropic's self-hosted gateway, and a developer connects Claude Code to it by signing in. It speaks the Anthropic Messages format, yet it is able to route requests to any upstream. For that reason Claude Code restricts what it sends over this connection: only the `anthropic-beta` values and model-capability assumptions that Amazon Bedrock and Google Cloud's Agent Platform accept too.